Priya, a game developer, copied her private key into a folder that a teammate's Windows account can also read. Her first sign-in to the studio's build machine from Claude Desktop failed and then went through, and afterwards the key file's permissions looked different.

This is expected when an SSH remote session in Claude Desktop uses the OpenSSH client on Windows. `ssh` ignores a private key file that any account other than the user, SYSTEM, or Administrators can read. After a sign-in fails because of such a file, Claude Desktop tightens the file's access list where it can and connects again.

To see what changed, Priya opens `ssh.log` in Claude Desktop's logs directory, which records the access list before and after. The tightened list stays even if the device later goes back to the built-in client.